The workflow of the legal-clinic draft skill, published in Anthropic's claude-for-legal repository, gives Claude an ordered sequence. Claude is told to match the requested document type to a template, gather facts from the case notes, and apply the formatting of the clinic's jurisdiction. It then drafts with three kinds of inline flags: `[FACT NEEDED]`, `[VERIFY]` and `[UNCERTAIN]`. The output is to carry a prominent AI-assisted label, a review checklist for the student and routing to supervision.